**I connected late, and a `workflow_run.phase_started` came in that says nothing about what the phase is called. Which event had that?**

The earlier `workflow_run.created` event for the same run had it. In Claude Managed Agents (beta), a dynamic workflow declares its phases, and `workflow_run.created` delivers them in a `phases` list. Each entry has an `id`, a `name` and a `description`.

`workflow_run.phase_started` is much smaller. Its payload is `workflow_run_id` and `workflow_run_phase_id`, with no name. If you missed the creation event on the primary thread's stream, list the session's events, which returns the workflow events too, and find the `created` event with the matching `workflow_run_id`. The `phases` list can be empty, and a started phase might not appear in it, so show the id when you find no name.